**Q: What if an edit through `/ip-legal:customize` contradicts something else in my profile?**

The customize skill in the ip-legal (IP Counsel) plugin, from Anthropic's claude-for-legal repository, tells Claude to flag the tension when a change would make the IP practice profile internally inconsistent. It offers two examples. One is trademark being out of scope while a trademark watch service is still configured. The other is an aggressive enforcement posture combined with the rule "all C&Ds go to outside counsel", where C&Ds are cease-and-desist letters. In cases like these, Claude is instructed to point out the conflict between the two settings.